**Authentication for Get Federation Rule**

The Claude API's Get Federation Rule endpoint, `GET /v1/organizations/federation_rules/{federation_rule_id}`, requires an OAuth access token carrying the `org:admin` scope. Admin API keys are not accepted on this endpoint, even though its path sits under `/v1/organizations`. The token travels as a bearer credential in the `Authorization` header. With it, the caller can read one workload identity federation rule, meaning a rule that binds an external OIDC identity to Anthropic.